**A stray comma and a test address**

Beatriz, who automates deployments, hand-edited the file that defines her plugin's hooks. She left a trailing comma in it and pointed an HTTP hook at an `http://` test address. When she selects **Validate** in the Claude plugin directory's developer portal, the plugin is blocked, and the report shows **hooks.json is invalid**, the title used for invalid JSON.

The directory checks that Claude Code can load `hooks/hooks.json`, and breaking any of these rules blocks the plugin:

- The file is valid JSON with a top-level `hooks` object, a `modules` array for a mod, or both.
- `hooks` uses only the hook events and hook types in the hooks reference.
- Each HTTP hook has an `https://` URL.

Beatriz removes the comma and gives the HTTP hook an `https://` URL, since the plain `http://` address would block the plugin by itself.